The /alts-brief skill in Anthropic's Claude for Financial Advisors plugin covers a household's alternative investments specifically. If the advisor asked for the whole household picture, or the request reads that way and not just as a question about the alts sleeve, the skill tells Claude to say in the brief that it covers alts only. Claude then points the advisor to /portfolio-rebalance-review for the full multi-asset drift review and rebalance prep.